Made-up incident threads serve as test fixtures in anthropics/oncall-kit, the GitHub repository for the On-Call Kit (an unmaintained reference implementation in which Claude investigates alerts in an incident channel). These threads form a corpus kept under the directory `test-fixtures/corpus/threads/`. One of them shows an alerts bot firing on 2026-06-11 and an engineer called Priya Shah resolving the problem, but neither the person, the date nor the result is real. Its heading carries the explicit marking "FICTIONAL — test fixture", and the file holding that thread is `INC-2008.md`.